**Isolating what Claude remembers in a Cowork project**

Two Claude Cowork projects don't pass what Claude learns to each other: context remembered from a project's tasks is applied to future tasks in that same project. Chats outside of projects are a different matter, since a project shares memory with them. To cut that link and make a project's memory entirely its own, open the project's page, look under Memory, and switch off the setting called "Use account memory."